Mei's team has a model allowlist it is happy with, except that it lets through one version the team hasn't tried yet. She would rather block that one than rewrite the list.

In a Claude apps gateway managed policy, the keys `deniedModels` and `availableModelsMatch` block specific models or versions that the `availableModels` allowlist would otherwise permit. They go in the policy's `code` or `cli` block in `gateway.yaml`. A request for a blocked model is rejected with a `400` at `/v1/messages`, and the model is left out of `/v1/models`.

Both the gateway and the Claude Code CLI enforce these keys, each with its own minimum version. The gateway's check requires Claude Code v2.1.299 or later on the gateway server. The CLI's check requires v2.1.283 or later on clients, and earlier clients ignore both keys. Mei checks the server version and her developers' versions before relying on either check.